A physician drafting her first Phase 3 drug protocol faces several rules on how long to keep study files, each naming a different period. She needs to know which one to write down.

Anthropic's anthropics/healthcare GitHub repository includes a clinical-trial-protocol skill, and one of its assets, FDA-Clinical-Protocol-Template.md, addresses this. The file is a suggested protocol format for NIH-funded Phase 2 and 3 trials run under an FDA Investigational New Drug (IND) or Investigational Device Exemption (IDE) application. Section 10.1.9.2, "Study Records Retention," instructs the protocol writer to specify the length of time the investigator maintains all records pertaining to the study. Where rules differ, the investigator "should use the most conservative rule for document retention," which the template explains as the rule with the longest period. She compares the periods that apply to her trial and states the longest one.